Sharing an account is not enough for two organizations to share a retention arrangement. If a second organization is created next to one that already has zero data retention, Claude Code use in the second stays outside the arrangement until the Anthropic account team enables it there too. The same step repeats for a third organization and every later one, since ZDR is a per-organization arrangement that new organizations do not inherit.